**Does every file name in an `ant` command need an at-sign?**

No. The leading `@` is what makes the Anthropic CLI (`ant`) replace a string in a stdin body or structured flag value with a file's contents. Some flags already expect a location on disk as their value, and those work with the path exactly as it would be typed elsewhere in the shell. An example is `--file` on `ant files upload`:

```sh
ant files upload --file ./prompts/researcher.txt
```